`ZoomCobrowseSDK` is the global name under which the customer-side CDN example in the zoom-cobrowse-sdk skill loads the Zoom Cobrowse SDK. The script comes from `https://us01-zcb.zoom.us/static/resource/sdk/${ZOOM_SDK_KEY}/js/2.13.2`, where `ZOOM_SDK_KEY` is the public SDK Key. The loader passes the name as its final argument:

```javascript
const ZOOM_SDK_KEY = 'YOUR_SDK_KEY';

(function(r, a, b, f, c, d) {
  r[f] = r[f] || { init: function() { r.ZoomCobrowseSDKInitArgs = arguments }};
  var fragment = a.createDocumentFragment();
  function loadJs(url) {
    c = a.createElement(b);
    d = a.getElementsByTagName(b)[0];
    c["async"] = false;
    c.src = url;
    fragment.appendChild(c);
  }
  loadJs(`https://us01-zcb.zoom.us/static/resource/sdk/${ZOOM_SDK_KEY}/js/2.13.2`);
  d.parentNode.insertBefore(fragment, d);
})(window, document, "script", "ZoomCobrowseSDK");
```